A freelance web developer has used Claude Code for weeks without touching a setting. Then one modest refactor takes far more time and tokens than it seemed worth, and she wonders what to adjust.

Her first step is to run `/usage` in the session, which shows where the cost went. One of four defaults of a new Claude Code session is usually the cause:

* Interactive terminal and VS Code sessions start in auto mode, where Claude works without stopping for routine approvals.
* The session runs Claude Opus at medium effort on most plans and providers. Effort is the main control for how long Claude thinks.
* It decides whether to delegate work to subagents.
* It compacts the conversation as it grows.

She was right to leave these alone until now. They are worth changing once a task costs more time, tokens, or interruptions than it should.